Just after midnight, a hotel concierge bot running on Claude Opus 5.6 through the Claude API starts rejecting guests who are mid-conversation. The logs show 400 errors. The bot prints today's date in its system prompt and sends earlier thinking blocks back.

The date change fails the prefix check, which requires `system`, `tools`, and earlier messages to match what preceded each thinking block when Claude wrote it. When `prefix_mismatch_behavior`, the beta setting that picks the outcome of a failed check, is unset, five models answer a failure with a 400 error: Claude Fable 5.2, Claude Mythos 5.2, Claude Mythos 5.1, Claude Opus 5.6, and Claude Sonnet 5.6. Message Batches API items are an exception. Moving the bot to Claude Sonnet 5.6 would therefore change nothing. The fix is to leave the system prompt as it was and give the new date in a message at the end.